Claude for Financial Advisors, a plugin of workflows for advisors in Claude Cowork, holds no client data, according to its Claude marketplace listing. It draws live data from the firm's own tools through third-party connectors. When a workflow would write something back to an external system, the advisor approves that write. The approval requirement covers any write back to an external system.